The Orion plugin for Claude supports meeting preparation through a client update request. An advisor asks for the update and receives performance, holdings, recent activity and relationship history pulled together into a meeting agenda with proposed talking points. Orion says this output is "grounded in the same data your firm already trusts." The plugin connects Claude to Orion Connect, Orion's portfolio accounting solution, and Redtail, its CRM.